# Troubleshooting: Claude for Google Workspace won't open or won't finish

These entries cover the beta Claude sidebar extension for Google Docs, Sheets, and Slides.

**Claude isn't available in a Word, Excel, or PowerPoint file.**
Google doesn't support extensions in those file types, even when they are opened in Docs, Sheets, or Slides. Convert the file with File > Save as Google Docs, Save as Google Sheets, or Save as Google Slides, and then open Claude in the new file.

**You dismissed a Google permissions screen and nothing opened.**
Google may ask you to review the extension's permissions before Claude opens, and cancelling that screen keeps Claude from opening. People whose admin installed Claude for them and already granted these permissions shouldn't see the screen at all.

**The sidebar appears, but actions never complete.**
Check the browser. This is how the beta behaves in Firefox, which is not supported. Switch to Chrome, Edge, or Safari.

**A task ended partway through.**
Two limits can cause this. Closing the sidebar stops the current task, so leave it open until Claude is done. Separately, a single long operation can run for up to six minutes before Google stops it. For a very large job, ask Claude to work in stages.

**You can't find voice dictation.**
The sidebar doesn't offer it.

**You can't find "Work across apps".**
That feature hands a task between Excel, Word, and PowerPoint. It belongs to Microsoft 365 and is not available in Google Workspace.